What began as Jonas's idle question about the export flow has become a reproducible bug, and the fix belongs to his teammate Marta. Jonas, a support engineer, worked it out with Claude in his own Slack channel and is about to copy the whole exchange into a document so she can start fresh.

The copying is unnecessary. With Claude Tag, anyone in the channel can steer a session by replying in its thread, so the thread is ready to share as it stands. Jonas invites Marta to the channel. If the channel is public, sharing the thread link works too.

From there the thread is hers to continue. She replies in it without re-mentioning `@Claude` and without starting over. Jonas can also ask Claude for a handoff summary in the thread so that she sees the state of the work in one message.